Field technicians use Omar's Kotlin chatbot over patchy hotel Wi-Fi. A dropped connection dumps a stack trace and ends the session, and nobody can tell what went wrong.

The recommended error handling for a Kotlin client of the Model Context Protocol (MCP), a program linking Claude to tool servers, covers his case with four practices. Errors should be modeled explicitly with Kotlin's type system. External tool and API calls belong in `try-catch` blocks when exceptions are possible. Error messages should be clear and meaningful. Network timeouts and connection issues should be handled gracefully.

The tutorial client's chat loop applies the `try-catch` advice around `processQuery`, the function that calls Claude and the tools:

```kotlin
try {
    val response = processQuery(message)
    println("\n$response")
} catch (e: Exception) {
    println("\nError: ${e.message}")
}
```

One case escapes `catch`: a failing tool answers with `isError` set and does not throw, so Omar must check that flag separately.